**Is it true that events can't show how a workflow run divided its work?**

*A colleague says that since Claude Managed Agents never returns the dynamic workflow, the only way to learn how a run split things up is to pay for another turn. Right?*

Your colleague is right that the workflow isn't returned, but wrong about the split. In Claude Managed Agents (beta), three things are readable with no paid turn:

- the run's phases, from the `workflow_run.created` event;
- each thread's first input, an `agent.thread_message_received` event on that thread's own stream;
- for any agent the workflow defined, the `system` field on the thread's `agent`.

Combined, these reveal how the work was divided and what every thread was initially told. The paid turn is needed only for the workflow text, which the agent has to print.